**My understanding is that the Postman connector has a getAllFolders tool, same as it does for collections. Correct?**

No such tool appears on the Postman connector's listing in the Claude marketplace. For Postman folders, the connector names four tools: createFolder, updateFolder, deleteFolder and getFolder. Collections get a fifth tool, getAllCollections, but the folder group on the listing stops at those four. You can count on tools for creating, updating, deleting and getting a folder when you use the Postman connector with Claude, and those four names are the exact ones listed.